If Anthropic asks an organization to implement its child-safety recommendations and the organization does not do so, its account is at risk. The same is true when a high violation rate continues. For organizations that give minors direct access to products built on Anthropic's API(s), either circumstance may result in the suspension or termination of the organization's Anthropic account.